Yuki configures Claude for a market-research team and wants a person to be consulted whenever the provider can't give an opinion on a shell command. In Claude Desktop on 3P with Google Cloud's Agent Platform, version 19.39161.1 or later, sessions in the Claude tab in **Manual** mode ask the inference provider to review Claude's shell commands. When a command gets no verdict from that review, the `builtinToolPolicy` setting decides what happens.

By default, the command runs, but Claude can refuse it if the request's content prevented the review, for example because the request was too long. With `Bash` set to `"ask"` in `builtinToolPolicy`, Claude asks the user first, which is the behavior Yuki wants. A command that the review flags is a different case: it doesn't run, and Claude doesn't ask the user.